**Missing-scope error while searching Zoom meetings or fetching assets**

A missing-scope failure during a Zoom meeting search is resolved by adding `meeting:read:search`, which is what the Zoom MCP server's `search_meetings` tool needs. If the same kind of failure appears while retrieving a meeting's linked assets, adding `meeting:read:assets` is the fix, since that scope covers `get_meeting_assets`. Both remedies come from the zoom-mcp skill in the partner-built Zoom plugin, kept in Anthropic's knowledge-work-plugins GitHub repository.